A new analyst at an insurance firm, Devon, connects Claude Code to the company's internal MCP server, which offers dozens of tools. He wants to browse all of them, and he wants to know which ones his employer has switched off before he asks Claude to use one.

The place to look is the tool list that Claude Code shows under the `/mcp` command:

```
/mcp
```

Claude Code 2.1.283 (September 25, 2026) improved that list in three ways. It showed more tools at once, it scrolled with the page keys and with the mouse, and it put a warning icon on tools that the organization had blocked. On that version Devon can page through the long list and read the warning icon as the sign that his organization blocked the tool.